**`ResultMessage` fields in the hosted agent's stream**

`ResultMessage` is the Claude Agent SDK message that sums up a finished run. The server in the Claude Cookbook notebook "Hosting your agent" (May 22, 2026, Python SDK) streams it with these fields: `subtype`, `duration_ms`, `duration_api_ms`, `is_error`, `num_turns`, `session_id`, `stop_reason`, `total_cost_usd`, `usage`, `result` and `structured_output`. The notebook's successful run showed the following status values:

```
"subtype": "success"
"is_error": false
"stop_reason": "end_turn"
```